**Decision guide: which safeguard fits which bash tool risk?**

The Claude API bash tool (`bash_20250124`) lets Claude request shell commands, which your application runs in a session it owns and answers with `tool_result` blocks. Each risk below has a matching control on the application side.

**You want to restrict which commands can run.** Validate each command before execution, and prefer an allowlist of permitted commands to a blocklist of forbidden ones. A blocklist lets through anything it failed to foresee. For example, an allowlist might contain `ls`, `cat`, `echo`, `pwd`, `grep`, `find`, `wc`, `head`, and `tail`.

**You doubt that validation catches everything.** A simple token check is a tripwire for obvious mistakes. It can miss an operator attached to a word, as in `cat data.txt|grep x`. The real control is isolation: place the session in a container or virtual machine, run it as the least-privileged user able to do the work, and regard every command as untrusted input.

**A command might consume too much of the machine.** Put limits on the shell process for CPU, memory, and disk, for example with `ulimit`.

**A command might never finish.** Assign every command a deadline. In a session that waits for a sentinel line marking the end of output, a command stuck waiting for input blocks everything indefinitely, because that line never appears. Once the deadline passes, stop the shell and whatever the command started, restart the session, and return the timeout message with `is_error` set to `true`.

**Output might contain secrets.** Redact credentials and other secrets before the text is returned to Claude.